In the Claude Python SDK, `skills.delete` takes the `skill_id` of a custom Agent Skill and deletes that Skill. A custom Agent Skill is a folder of instructions, scripts and resources that you uploaded to your Claude API workspace. The deletion reaches further than the Skill record: every version created for the Skill is deleted along with it. Custom Skills belong to the whole workspace, so any API key with access to that workspace is able to make this call.

```python
import anthropic

client = anthropic.Anthropic()

client.skills.delete(skill_id="skill_01AbCdEfGhIjKlMnOpQrStUv")
```